**The sampled flag as a per-batch tracing switch**

The sampled flag in a `traceparent` header can control tracing for one Message Batch on the Claude API. According to the December 10, 2026 release notes, sending the batch's create request with a `traceparent` header whose sampled flag is off turns off the `anthropic.messages.create` spans for that batch. Those are the spans the API otherwise emits as it processes the batch's requests. The choice is made on the create request and applies to the batch it creates.